For a file that is too big for an `@` mention to load in Claude Code, give Claude the file's path and ask it to read the file that way. You can tell that size was the reason when Claude Code follows the mention with the notice `not read: too large`.